Olga's software company sells to customers on different clouds. She has sketched three separate functions to build bulk job payloads for Claude, one per hosting option, and wonders whether that is necessary.

One builder covers the documented examples. For the Message Batches API, the body sent to create a batch is the same on the Claude API, Claude Platform on AWS and Google Cloud (Anthropic managed):

```json
{
  "requests": [
    {
      "custom_id": "my-custom-id-1",
      "params": {
        "max_tokens": 1024,
        "messages": [{"content": "Hello, world", "role": "user"}],
        "model": "claude-opus-5-5"
      }
    }
  ]
}
```

`requests` is the list of individual requests. Each has a `custom_id`, which must be unique within the batch and is used to match results, and `params`, which holds the Messages API parameters. Olga can share this code and keep only the URL, authentication and workspace handling per platform.